**A raw newline in a mirrored MCP parameter header**

A carriage return, line feed, null byte or non-ASCII character arriving unencoded in a mirrored tool-parameter header forces an MCP server to refuse the request. Clients avoid this by Base64-encoding such values in the form `=?base64?...?=`. The headers concerned are the `Mcp-Param-{Name}` headers of the Model Context Protocol's Streamable HTTP transport, and the MUST-level rejection rule comes from SEP-2243, "HTTP Header Standardization for Streamable HTTP Transport", created 2026-02-04. That proposal reached Final status and does not reflect later protocol changes, which the current specification covers.